A finance lead at a bike-rental app asks for a monthly ceiling on what each developer can spend on Claude Code. The engineering manager has been doing this manually, messaging people who seem to use too much, and he also wants coding sessions to take only part of the organization's throughput.

The Claude Code workspace on Claude Platform covers both requests. Anthropic creates it automatically when a member first signs in to Claude Code with a Claude Console account. It supports per-user monthly spend limits and is the only workspace that does, so the same control isn't available in the workspace behind the rental app's own API calls.

Throughput has its own control. Claude Code usage is rate-limited separately, and admins can cap its share of the organization's limits under Rate limits in the Claude Console (`platform.claude.com/spending/rate-limits`).